`ANTHROPIC_API_KEY` takes precedence over `ANTHROPIC_AUTH_TOKEN`: if both environment variables are set, the `ant` CLI and the Anthropic SDKs (such as Python, TypeScript, C#, and Go) send the API key. Admin API requests for customer-owned storage in the Enterprise Frontier Safeguards beta need an access token with the `org:admin` scope. Unset the key and put the token in the other variable:

```bash
unset ANTHROPIC_API_KEY
export ANTHROPIC_AUTH_TOKEN="<org:admin access token>"
```